When upgrading an Amazon Bedrock integration from Claude Opus 4.6 to Claude Opus 4.7, changing the version digit is not the whole edit. The end of the ID changes too:

```text
anthropic.claude-opus-4-6-v1
anthropic.claude-opus-4-7
```

The second ID is shorter because Anthropic dropped a suffix from Bedrock model IDs, starting with Claude Sonnet 4.6. Claude Opus 4.6 is the last model whose Bedrock ID includes that suffix, `-v1`.